Authorizing individual users at the data layer, and adding a second defense beyond transport authentication, are two goals that a Claude Platform MCP tunnel deployment (research preview) meets by making all of its upstream MCP servers demand OAuth, following the MCP authorization spec. A companion practice is to keep those servers narrow, so that none offers tools or data beyond what it needs for its job.